The path `/v1/organizations/telemetry_destinations/{destination_id}` accepts both POST and DELETE in the Claude API's beta Telemetry Destinations endpoints. A POST updates the OpenTelemetry destination: it can change the destination's settings, its state, or which workspaces it covers. A DELETE removes the destination together with its workspace list.

```
POST   /v1/organizations/telemetry_destinations/{destination_id}
DELETE /v1/organizations/telemetry_destinations/{destination_id}
```